Batch processing on Claude Platform handles large volumes of requests asynchronously. It fits workloads that don't need real-time responses. Message streaming serves a different need, since it delivers a single Messages API response incrementally so that text can be processed as it arrives. A developer with many requests and no need for immediate answers can use batch processing.